An elementary literacy coach supports both a third-grade and a fifth-grade team, and she wants to know how their end-of-lesson writing should differ. Anthropic's `k12-lesson-plan-creation` skill, from the `anthropics/k12-teacher-skills` repository, draws that line in its typical ELA arc for grades 3–5.

For every grade in the band, the Writing Task is text-dependent. The skill's sample frame reads: "Using evidence from paragraphs ___ and ___, explain how the author shows…" The kind of writing changes with grade, with opinion in grades 3–4 and argument with evidence in grade 5. The coach's third-grade team would therefore assign opinion writing, while her fifth-grade team would assign argument backed by evidence. Both teams' lessons end with an Exit Ticket, which is one text-dependent question requiring inference or craft analysis.